**We'd like five people to try Claude's Microsoft 365 connector before the whole company gets it. Best way?**

Use app assignment, the recommended way to restrict who can use the connector. Start by enabling it: on Team and Enterprise plans an Owner does this in organization settings, while people on individual plans can connect directly. A Microsoft Entra Admin then completes the pre-consent setup. Next, use Microsoft Entra Enterprise App assignment to limit access to specific users or groups, for instance by assigning only a group such as "IT Security Test Group" to the app. From there, expand the assigned groups progressively to roll the connector out gradually.